**Q: Anthropic has limited our organization to billing customers. Does that change how we set up user profiles for Linked billing?**

Yes. Under that limitation, the request that creates a user profile (the record standing for a customer in your organization) must also include this field:

```json
"access_type": "passthrough"
```

Leave it out and you can't bill the profile. A basic create request with only a name and `reference_id` isn't enough in your situation. For profiles you already have, update the existing profile's `access_type` instead of creating a replacement. The requirement is tied to organizations that Anthropic has limited to billing customers, and it applies within Claude Platform's Linked billing beta, which charges Claude API requests to a customer's Claude organization.